Reconciling the conversions that Meta attributes to ads with the figures in analytics and CRM (customer relationship management) data is the task of one skill from Automations.app. The reconciliation relies on explicit windows, conversion definitions, and time zones. Within the Claude marketplace plugin Meta Ads Skills - Automations.app, this skill is listed as meta-ads-attribution-reconciliation.